**The `cma-server` container's memory limit in Docker Compose**

In the Docker Compose deployment of self-hosted Claude Managed Agents, the `cma-server` container has no memory limit by default. That gives an event read limit (the most bytes of one thread's events read into memory) of 512 MiB. To raise it, give the `cma-server` service in `docker-compose.yml` a memory limit of 6 GiB or more. Once sessions are idle and their sandboxes have stopped, recreate the container and check its state:

```bash
docker compose up -d --force-recreate cma-server
docker compose ps cma-server
```

The second command should show `healthy`.